**Is the Claude Tag Notion connector an MCP server?**

*I assumed the Notion option in Claude Tag was just an MCP server, or the same Notion connector I already added to my own claude.ai account. Which one is it?*

It's neither of those. The Notion connector for Claude Tag calls Notion's HTTP API, and its connect form presets the allowed website to `api.notion.com`. It isn't an MCP server, and it isn't a member's personal claude.ai connector. An admin adds it under Organization settings > Claude Tag > Claude's connectors, using the secret from a Notion internal integration, and pairs it with the Notion plugin from Anthropic's plugin marketplace so Claude knows how to call the API.